An IT helpdesk agent on Claude Opus 5.6 should be told after every tool call to log what it did, and its developer wants prompt caching to keep working through long loops.

With the Claude API beta `mid-conversation-system-clear-at-2026-08-21` on a supporting platform, the loop appends a fresh `role: "system"` message carrying `clear_at: "next_user_message"` after each `tool_result` message. Earlier copies are never deleted, since removal is a history edit that makes the cache miss. Each copy renders for one turn and then costs no input tokens.

```json
{"role": "system", "content": "This app received the following while you were working. Log this step in the ticket.", "clear_at": "next_user_message"}
```

The opening sentence matters because Claude Opus 5.6 might ignore a system message after tool results unless it names its source. Claude Sonnet 5.5 is the exception to the pattern, as it can ignore reminders sent after every tool result.